Every night, a market-research company runs thousands of competitor summaries as a bulk job. The team wants a lower-cost model to write them with guidance from a stronger one, and finance wants a cost figure for each summary.

The Claude advisor tool (beta, type `advisor_20260301`, header `advisor-tool-2026-03-01`) is supported with batch processing. It lets the executor model, which writes the output, consult an advisor model mid-generation. In a batch, `usage.iterations` is reported per item, so each summary carries its own breakdown.

Cost tracking should read that array. Entries with `type: "message"` are billed at the executor model's rates, and entries with `type: "advisor_message"` are billed at the advisor model's rates. Top-level `usage` fields cover executor tokens only, so a report built on those totals would omit the advisor's share for each batch item.